Parents opening the school bus tracker that Grace built with AI see a large logo, a welcome paragraph and a settings menu. The arrival time, the one thing they came for, sits at the bottom of the screen.

Information Hierarchy, one of four evaluation criteria in Claude Academy's lesson "Discernment for user experience", catches this with a single question: is the most important information the first thing users see? The lesson belongs to the "AI Fluency for Builders" course and uses the criterion to assess a clinic app rebuilt with AI. Grace's tracker fails the test. She can decide that arrival time matters most, write that ordering into her design spec, and check the rebuilt screen by noting what she sees first.